**Q: My team writes Python, not JavaScript. How do we get a Zoom RTMS webhook server up and listening?**

The Zoom RTMS Python SDK is imported as `import rtms`. You register a webhook handler with the `@rtms.onWebhookEvent` decorator, read `event` and `payload` from the webhook dict that the handler receives, and start the webhook server's main loop with `rtms.run()`. The example in the Zoom plugin's RTMS SDK quickstart also loads environment variables with `load_dotenv()` before anything else runs. Its skeleton looks like this:

```python
import rtms
from dotenv import load_dotenv

load_dotenv()

@rtms.onWebhookEvent
def handle_webhook(webhook):
    event = webhook.get('event')
    payload = webhook.get('payload', {})

if __name__ == '__main__':
    print('Webhook server running...')
    rtms.run()
```

In the full example, the handler goes on to create an `rtms.Client()` for RTMS started events and calls `client.join(payload)`.